**What a payroll run sheet or recap must leave out**

Bank numbers, home addresses, dates of birth and SSNs are not to appear in anything produced while planning payroll, whoever they belong to. That covers all outputs of the chain, from the cash forecast through the final recap. The restriction cites `shared/personal-data.md`, a shared document in Anthropic's Small Business plugin, and is written as an instruction to Claude in the plugin's plan-payroll skill.